The schedule that Claude sends back to Cowork after reading a calendar through an O365 MCP connector isn't checked by a Claude Enterprise organization's AI security server today. What led up to it is checked. The server gives an allow or deny verdict on the incoming prompt, on the tool call (provided **Validate tool calls** is on), and on the tool result from the connector, and the flow continues only after each verdict. The feature that draws this line between hooked steps and the unhooked response is Inference hooks.